**Availability of the interactive connectors update**

The update that lets interactive connectors open the whole tool in Claude was, according to Anthropic's changelog, rolling out on the web and in the Claude desktop app on all plans. It came as part of the new Claude that brings chat and Cowork together. Because of that, a user sees the update only once their account has the new Claude.